Which web console should someone open to manage Claude on AWS? For `bedrock-runtime` and `bedrock-mantle`, the two Amazon Bedrock offerings, the answer is the Bedrock Console. Claude Platform on AWS, which Anthropic operates, works another way: access starts in the AWS Console and leads to `platform.claude.com`, the address of the Claude Console.